**`hooks/hooks.json` and the script folder**

A plugin's `hooks/hooks.json` file holds the hook that an administrator copies when moving it into Claude Code managed settings on a Claude Desktop SSH remote machine. The scripts that the hook runs, along with the files those scripts read, go from the plugin into a folder on that machine. Each user the hook applies to needs permission to read the folder and run the scripts. Write access to the folder, its contents and its parent folders belongs to an administrator only.